**Q: My manager won't approve spending on a test run. Is our Claude API cost optimization dead without a measured baseline?**

It can continue. When the paid baseline run (running an eval or replaying real requests, which spends API money) is declined, estimate the cost-per-task baseline from two inputs: the code itself, and any bill figure you can read off the Console. The condition is that the number is labeled as an estimate, so nobody mistakes it for a measurement. The `/claude-api cost-optimize` workflow does exactly this when you decline the spend. Check history first, though, because usage and cost reports or logged `usage` objects give a baseline for free.